**Q: I want to see how our organization's chat projects are being used. Am I right that the Claude API has an analytics call that breaks this down project by project for a single day?**

Yes. The Claude API endpoint for this is named Get Chat Project Usage, and it sits among the organization analytics endpoints for the Chat app. You send a GET request to this path:

```
GET /v1/organizations/analytics/apps/chat/projects
```

The response gives activity for each project on a given day. Results use cursor-based pagination, meaning that the data comes back in pages and a cursor marks your position so that you can fetch the next page of projects.